**Access Transparency: what gets recorded and why**

Access Transparency is a Claude Platform capability that gives an organization an audit record of human access to its data by Anthropic personnel. The record is delivered through the Compliance API, in the Activity Feed, which is that API's stream of audit events.

The unit of record is a single view. While the capability is enabled, each time an Anthropic employee looks at the organization's retained covered content, an `anthropic_access` activity is written to the feed. Covered content means prompt and response content sent through the Claude Messages API or Claude Code sessions, within the APIs and features that zero data retention (ZDR) covers and on eligible products and platforms. Anthropic's internal tooling that can reach this content is instrumented to emit an event on every view.

Anthropic personnel can't open customer content for arbitrary purposes. There are two grounds for access, safety review and incident response, and each access happens under a published reason code.

The word "human" sets a boundary. Model serving, safety classifiers and abuse-detection pipelines handle content as part of normal operation, and none of them produces an `anthropic_access` event. Anthropic's automated safety systems run in a secured pipeline that has no interactive human access. An `anthropic_access` entry in the feed therefore signals that a person viewed content, and a request that only passed through a classifier leaves no such entry.